**How Terraform describes Claude Tag settings**

Claude Tag controls how Claude behaves in Slack, and the Claude Tag API exposes those settings to code. The API is in beta, under the beta header `experimental-claude-tag-2026-10-21`, and only Claude Enterprise organizations can use it.

Terraform manages systems from configuration files. Anthropic's Terraform provider includes a family of resources whose names match `anthropic_beta_claude_tag_*`, and these resources make the Claude Tag API calls on your behalf. A change to what Claude does in Slack therefore becomes a change to a configuration file, and it passes through the review process that your infrastructure already uses.

Each resource covers exactly one Slack channel or one Slack workspace, and it is a full declaration of that object's settings. It isn't a partial patch. When a setting is absent from the resource, Terraform clears it. The one exception is a channel's reply mode, which Terraform does not clear when you omit it.

A cleared setting falls back to an inherited value. In a channel, for example, the workspace's value takes effect. Suppose a workspace is managed by an `anthropic_beta_claude_tag_slack_workspace` resource with this argument:

```hcl
settings = {
  enabled = true
}
```

That argument turns Claude on in every channel that has no value of its own. If a channel resource in that workspace leaves `enabled` out, Terraform clears the channel's own value, the workspace's `true` applies, and Claude is on in the channel. The workspace resource works on a workspace that is already set up in Claude Tag, such as one connected by an organization owner.